The tres-ledger-link skill of the TRES Finance plugin for Claude Code specifies letter case for several ledger URL filters. `platforms` takes lowercased platform names such as `ethereum` or `bitcoin`, not the uppercase enum, and `filterByBookmark` takes lowercased bookmark types. By contrast, `activities` takes uppercase tag IDs such as `SPAM` or `STAKING`, or the value `no-label`. `assetClasses` takes asset class enum IDs such as `CRYPTO`, `FIAT` or `NFT`, and `actions` takes financial action enum names such as `SEND` or `RECEIVE`.

```
?platforms=ethereum&activities=STAKING&actions=RECEIVE
```